A translation service lets customers choose among several Claude models. Its developer is writing a refusal retry that avoids paying twice to cache long documents, and needs to know which model choices the saving covers.

The feature is fallback credit, in beta on the Messages API: a refusal returns a token, and a retry that sends it is billed as if the conversation had been on the fallback model all along. Its supported models are:

- Fable: `claude-fable-5-2`, `claude-fable-5-1`, `claude-fable-5`
- Mythos: `claude-mythos-5-2`, `claude-mythos-5-1`
- Opus: `claude-opus-5-6`, `claude-opus-5-5`, `claude-opus-5`
- Sonnet: `claude-sonnet-5-6`, `claude-sonnet-5-5`

Send `fallback-credit-2026-07-01` on both requests. The retry must go to a permitted fallback model within 5 minutes, with the token from `stop_details` set as `fallback_credit_token`. A request refused by `claude-opus-5-5`, for example, can be retried on `claude-opus-4-8`.